Cache multipliers, the factors that price writes and reads in Claude prompt caching relative to base input, stack with other pricing modifiers. Among these are the Batch API discount for asynchronous requests and the 1.1x data residency multiplier for US-only inference on Claude 4.6 and later models. For example, a 5-minute cache write on Claude Opus 5.6 costs $5 per million tokens at standard pricing, and $5.50 per million tokens when the request sets `inference_geo: "us"`.